**Why a Windows sandbox needs more than a separate account**

On Windows, folders made under `C:\`, directory trees on data drives and `PATH` entries outside `Program Files` can be writable by the `Users` and `Authenticated Users` groups. Because the account that runs sandboxed commands belongs to `BUILTIN\Users`, its normal token would reach those locations even when the `filesystem.allowWrite` list of writable paths omits them. Closing that gap is the job of the write-restricted token, under which Anthropic Sandbox Runtime (srt), in its alpha Windows support, runs every sandboxed process.